The scenario assumptions table in the initiating-coverage skill has a column each for Bull, Base and Bear. Its template lists four rows: Revenue CAGR (compound annual growth rate) for 2025-2029, gross margin in 2029E, EBITDA margin in 2029E, and CapEx (capital expenditures) as a % of revenue. A final placeholder reads "[Add other key assumptions]." The table is on the Scenarios tab built in Step 8 of Task 2, and the skill belongs to the equity-research plugin in Anthropic's anthropics/financial-services GitHub repository.